The `title` and `body` attributes are both required in `organizationAnnouncement`, the Claude Desktop on 3P key (since 5.1231.0) that shows all users a closable message. `title` is one line of plain text, up to 80 characters. `body` is Markdown of up to 1,000 characters with paragraphs, bold, lists and links; anything else shows as plain text or is left out. Links take the form `[words](address)` with an `http` or `https` address. Invalid or overlong text means nothing is shown, and the log says why.

```json
{
  "organizationAnnouncement": {
    "title": "Training session on Friday",
    "body": "**Sign up** on the [training page](https://example.com/training)."
  }
}
```